**Re-setting the served version with `POST /v1/organizations/plugins/{plugin_id}`**

This Claude Enterprise Plugins API endpoint chooses which version of an organization-owned plugin members are served, which pins the plugin.

```
POST /v1/organizations/plugins/{plugin_id}
```

Every successful call records the pin as set through the API again and cancels any wait, meaning a stored version pending its content scan. No field reveals whether the pin was last set through the API or in claude.ai. A pipeline that should control what is served therefore sends this request on each run, naming the version it wants, even when that version is already the served one.